The training data cutoff of Claude Sonnet 4.6 is January 2026, five months after its reliable knowledge cutoff of August 2025. The second term marks the date through which a model's knowledge is most extensive and reliable. Current models have later reliable cutoffs: June 2026 for Claude Fable 5.2 and Claude Haiku 5.5, and October 2026 for Claude Opus 5.6 and Claude Sonnet 5.6.